`client.messages.create` in the Anthropic Python SDK enables web fetch through its `tools` argument. The entry gives a versioned `type` and the name `web_fetch`, and it may carry options. This call uses the basic version and allows up to five fetches in the turn:

```python
client = anthropic.Anthropic()

response = client.messages.create(
    model="claude-opus-5-6",
    max_tokens=4096,
    messages=[
        {
            "role": "user",
            "content": "Please analyze the content at https://example.com/article",
        }
    ],
    tools=[{"type": "web_fetch_20250910", "name": "web_fetch", "max_uses": 5}],
)
print(response)
```

Replacing the last argument with `tools=[{"type": "web_fetch_20260318", "name": "web_fetch"}]` selects a version with dynamic filtering, where Claude filters fetched content with code before it enters context.